**Q: Once a one-off artifact from Claude has served its purpose, is there any reason not to just let it go?**

The Claude Code team advises saving the prompt or layout first. In Kevin Martin's December 16, 2026 article on the team's use of Artifacts, several ephemeral (short-lived) artifacts had a limited shelf life but contained parts the team kept to reuse later. One engineer had Claude put every design decision for a build on a single artifact and kept that format as a rerunnable skill. A user researcher's artifact for exploring free-text survey answers started as a snapshot, and its topic list and filters moved into the team's permanent research tool the next day.